Counting requests in a log file is how the developer of a dog-walking service's visit-note writer guesses what her app spends on the Claude API, but the tally gives her no dollar figure. The Claude Console tracks spend on its Cost page, at `platform.claude.com/spending/cost`, so she can read the amount there and compare it with the $100 USD monthly API credit included in her Claude Max plan.

Two things mainly decide that amount: the model that the application calls and how often the application runs. If the Cost page shows more than she expected, those are the first places to look. She can ask whether each visit note needs the model she picked, and whether the app has to run as frequently as it does.